**Planning memo: changing model or cloud platform for an app that uses structured outputs**

An invoice-parsing app sends a plain JSON schema with each request so that Claude's answer follows it. This is the structured outputs feature, and its status is stable. The team is considering a newer model and a different host, which raises three checks.

**Is the target model supported?** Raw-schema structured outputs work on these models, grouped by version number:

- 5.x: claude-fable-5-2, claude-mythos-5-2, claude-fable-5-1, claude-mythos-5-1, claude-opus-5-6, claude-sonnet-5-6, claude-opus-5-5, claude-sonnet-5-5, claude-haiku-5-5
- 5: claude-fable-5, claude-mythos-5, claude-opus-5, claude-sonnet-5
- Preview: claude-mythos-preview
- 4.x: claude-opus-4-8, claude-opus-4-7, claude-opus-4-6, claude-sonnet-4-6, claude-opus-4-5-20251101, claude-haiku-4-5-20251001

A move from claude-sonnet-4-6 to claude-sonnet-5-6, for example, stays within the list.

**Is the target platform supported?** The feature is stable on the Claude API, Amazon Bedrock, Amazon Bedrock (bedrock-runtime), Claude Platform on AWS, Claude Models on Google Cloud in both its Anthropic managed and Google managed forms, and Microsoft Foundry.

**What are the retention terms?** Eligibility for zero data retention (ZDR) is qualified, and Covered Models are subject to restrictions, so the model choice matters here as well. Neither prompts nor Claude's outputs are stored. The JSON schema alone is cached, and the limit of up to 24 hours counts from its last use. If the app later sets `strict: true` on a tool to get strict tool use, these terms extend to it, because both features share one grammar pipeline.